**Derived fields in the sample compile**

A derived field, in the Claude Cookbook guide "Content policy enforcement with Claude", is a field the compiler creates when a clause needs judgment rather than a value comparison. Each one has a `judge` instruction, a yes/no question answered during extraction. In the sample compile of the guide's synthetic ad policy, Claude created fields such as `responsible_drinking_message_present`, `depicted_person_apparent_under_25`, `guaranteed_winnings_or_risk_free_bet_claim` and `credit_terms_shown`. That policy is invented and is not compliance guidance.